**Storing the critique along with the final text**

Suppose a team wants a record of the first version of a help article, the critique of it, and the improved version. Giving each stage its own Claude API call makes that possible, since results can be logged, evaluated, or used to branch at any point. In the first call Claude writes the article. In the second it reviews the article against the team's criteria, and in the third it revises according to that review. This sequence is the self-correction chain, the most common form of prompt chaining (splitting a task into sequential calls).